A site reliability engineer runs Claude Code inside a tmux session on a remote server. He presses Ctrl+B and Claude Code does not react. His colleague, who uses GNU screen, has the same complaint about Ctrl+A.

These are known terminal conflicts with Claude Code shortcuts. A terminal multiplexer such as tmux or GNU screen has a prefix key of its own. Ctrl+B is the tmux prefix, and pressing it twice sends it through to Claude Code. Ctrl+A is the GNU screen prefix. A third key, Ctrl+Z, may conflict because it is the Unix process suspend shortcut (SIGTSTP).

The engineer can fix his case by pressing Ctrl+B twice. When either of them picks custom shortcuts in `~/.claude/keybindings.json`, which the `/keybindings` command creates or opens, these three keys are the ones that may clash with the terminal environment.